Extra hook, MCP server or LSP server configuration in a Claude Code plugin loads alongside the default files. Hooks beyond `hooks/hooks.json` go in the `hooks` key of the manifest, `plugin.json`; LSP servers beyond `.lsp.json` go in `lspServers`; MCP servers beyond `.mcp.json`, including `.mcpb` or `.dxt` bundles, go in `mcpServers`. All three keys take a `.json` path, an inline object, or an array of these, with inline servers keyed by name. When an MCP server name appears twice, the later declaration wins.